**Finding a transcript, a tool or a skill**

To read what an agent did during an eval run, open `evals/reports/<timestamp>/<agent>.json`; for the slow tasks' baseline figures, see `evals/baseline_starter.json`. Helper code for Claude Managed Agents sits in `agents/cma.py`. Each of the five skills has a file matching `.claude/skills/*/SKILL.md`. The twelve legacy tools exist twice: `agents/before/tools.py` is the copy for the local before-agent, while `agents/sandbox_tools.py` gets uploaded under the name `tools.py`. These paths map out StockPilot, Anthropic's agent-decomposition workshop from Code with Claude 2026.